**Decision guide: which kind of connection and token can bill?**

In Claude Platform OAuth (a beta), a connection records a link to your app and has an ID beginning with `ocon_`. There are two kinds, and their access tokens have different billing powers.

| Question | Customer's connection | Sign-in connection |
| --- | --- | --- |
| What does it tie together? | The customer's Claude organization and one of your user profiles | A person's Claude account and your app |
| Whom can its access token bill? | That customer only | Nobody |

**You want to bill a customer.** You need a customer's connection. Its user profile is the record that your own Claude organization keeps to represent that customer.

**You have several customers.** An access token from one customer's connection can't be used to bill another, so keep track of which token belongs to whom.

**You hold only a sign-in connection for someone.** Its access token gives you no way to bill, whoever the person is.

**You want a refresh token.** A connection's OAuth tokens are the access token that `auth.claude.com` returns for it and, with `offline_access`, a refresh token. The refresh token is the part tied to `offline_access`.

**You need to end access.** The revocation endpoint, `https://auth.claude.com/v1/oauth/revoke`, follows token revocation (RFC 7009) and extends it: a connection ID or a user profile ID works as well as a token. Send exactly one of `token`, `connection_id`, and `user_profile_id`. Sending none, or more than one, returns `invalid_request`.